# Questions and Answers on Healthcare MCP Tools

These questions concern the MCP connectors described in the tool reference of the Prior Authorization Review Skill, a Claude Code skill for health insurance payers in Anthropic's anthropics/healthcare repository.

**Which tool shows what has changed lately in Medicare coverage?**
The CMS Coverage connector's `cms_whats_new` finds newly published or recently updated coverage determinations. By default it looks at the last 30 days.

**What is MEDCAC, and can it be searched?**
MEDCAC stands for the Medicare Evidence Development & Coverage Advisory Committee. Its meetings are searchable with `cms_search_medcac`, also in the CMS Coverage connector.

**Where do a trial's eligibility criteria come from?**
They are returned by `trials_details` in the Clinical Trials connector, which fetches one specific trial by its identifier, the NCT ID. The same call covers outcomes, study design and contact information.

**Can many provider numbers be checked at once?**
Yes. The NPI connector's `npi_verify_credentials` batch-validates NPIs, the 10-digit provider numbers, by checking that the format is valid and confirming registration status in NPPES.

**How can diagnosis codes be browsed?**
The ICD-10 connector has three tools for it. For orientation, `icd10_chapters` lists the 21 ICD-10-CM chapters and their code ranges. For a slice of the code set, `icd10_category` browses by chapter, body system or condition type, such as "circulatory" or "diabetes". For a broader or more specific code, `icd10_hierarchy` follows parent-child relationships in the code tree.